"Direct," in Anthropic's "Building with the Claude API" course, describes how a request to Claude is structured. A direct prompt gives instructions rather than asking questions, and it starts with a direct action verb such as "Write," "Create," or "Generate." The course pairs directness with clarity as the two principles for a prompt's first line.